A maintenance lead is asked to explain an availability figure of 62% and suspects the trouble lies in the arithmetic, not the machines. The `time-config.md` file in the Claude for Manufacturing plugin supports asking that question. Planned production time is the denominator of OEE availability. It consists of scheduled shift hours minus whatever the plant excludes, such as planned maintenance windows, breaks or scheduled changeovers. The file notes that this definition decides whether 62% is a maintenance problem or a definitional artifact. During setup, the `onboarding` skill's time interview asks each site what counts as planned production time, meaning exactly what is subtracted from the scheduled hours.